**PermissionRequest hook rewrites and the sandbox**

A PermissionRequest hook in Claude Code can rewrite a shell command. Version 2.1.328, released November 19, 2026, changed what happened when the rewritten command was a sandbox-excluded command, meaning one excluded from the sandbox. From that release, the rewritten command ran outside the sandbox.